**Does buying Claude through AWS Marketplace confer FedRAMP authorization?**

No. Anthropic states that buying through AWS Marketplace doesn't change a product's authorization, so a government buyer gains no FedRAMP status (FedRAMP being a certification for cloud services) by choosing that channel. The point applies to two Anthropic products listed on the marketplace, and neither of them is FedRAMP authorized. One is Claude Enterprise. The other is the Claude API billed through AWS, which goes by the name Claude Platform on AWS.